The Remote MCP connector, which Remote's Claude marketplace listing offers for connecting AI tools to Remote's global employment infrastructure, has three tools for career development and documents. They are `list_employee_career_goals`, `list_career_feedback` and `list_employee_documents`. All three names begin with `list_`, and they are the final three of the 24 tools that the listing names.